# Questions about data handling and API coverage for Claude adaptive thinking

Adaptive thinking lets Claude judge each request and reason only as long as the request and the effort setting call for. A Messages API request selects it with this field:

```json
{
  "thinking": {"type": "adaptive"}
}
```

**Is adaptive thinking eligible for zero data retention?**
Yes. The feature is eligible for zero data retention, abbreviated ZDR, but restrictions apply to the group of models that Anthropic calls Covered Models. Check whether the model you plan to call falls in that group.

**What is its HIPAA status?**
Adaptive thinking is HIPAA eligible. The Covered Models note is attached to the ZDR status, and the HIPAA status is stated simply as eligible.

**Which endpoint do these statuses describe?**
Both describe `/v1/messages`. No other endpoint is named as applicable for this feature's data handling.

**Does adaptive thinking exist outside the Messages API?**
It does: in Managed Agents it is always on. Platform coverage differs, though. Claude Models on Google Cloud (Google managed) shows adaptive thinking under the Messages API only, and the same goes for Microsoft Foundry, whether hosted on Anthropic or on Azure. No Managed Agents listing exists for those three.

**Can Claude Mythos Preview use adaptive thinking on those three platforms?**
It isn't listed on any of them. Claude Mythos 5.2, 5.1 and 5 are listed on Google-managed Google Cloud and on Anthropic-hosted Foundry, but Claude Mythos Preview is not, and Azure-hosted Foundry lists no Mythos model. The Claude API is where Mythos Preview appears for adaptive thinking.